At a logistics firm, Tomás tests tool servers written by two teams, one in Python and one in Node.js. His workaround is to start each server in a separate terminal and keep a different test script per language.

One program can replace those scripts. The Python client from the Model Context Protocol (MCP) "Build an MCP client" tutorial (Python MCP SDK 2.4.0 or higher) accepts any command that starts a stdio server, along with that command's arguments. A stdio server is one that communicates over standard input and output. The client launches the server itself as a subprocess, so no second terminal is needed, and it lists the available tools once the connection is open.

```python
await client.connect_to_server(sys.argv[1:])
```

Everything Tomás types after `client.py` becomes the server command, whether it begins with `uv` or `node`.